**One check before running leftover tool calls**

Before executing tool calls left at the end of an interrupted stream on a Claude message thread (beta), ask whether the request used a strict tool or a JSON output format. If it did, skip the calls and create a new thread without that response, ending on your own last message. If it didn't, answer them in the next message. The leftover calls exist because the SDK thread helper preserves completed blocks and received text from a dropped stream, then sends everything in a new create request on the following turn.